`verifyWebhookSignature(req)` checks the signature on an incoming request in the webhook example of the Zoom plugin for Claude (anthropics/knowledge-work-plugins). It reads two headers, builds a message from `v0`, the timestamp and the JSON body, and hashes it with HMAC-SHA256, a keyed hash, using `ZOOM_WEBHOOK_SECRET`. The hex digest, prefixed with `v0=`, must equal the `x-zm-signature` header. When it does not, the server answers HTTP 401 with "Invalid signature".

```javascript
function verifyWebhookSignature(req) {
  const signature = req.headers['x-zm-signature'];
  const timestamp = req.headers['x-zm-request-timestamp'];
  const payload = `v0:${timestamp}:${JSON.stringify(req.body)}`;

  const expectedSignature = `v0=${crypto
    .createHmac('sha256', process.env.ZOOM_WEBHOOK_SECRET)
    .update(payload)
    .digest('hex')}`;

  return signature === expectedSignature;
}
```